**How do I see what Claude actually returned when deserializing into my Java class blows up?**

Read the error message. With structured outputs in the Claude Java SDK, an error during conversion of the JSON response to an instance of your class includes that JSON response in the message, specifically to help with diagnosis.

The same behavior calls for care, since anything in the response is then also in the error text. If your JSON response might contain sensitive information, you have two ways to handle it: avoid logging it directly, or redact the sensitive details from the error message first.